Implementing a newly accepted protocol change, an SDK maintainer notices that one sentence in the Model Context Protocol (MCP) specification can be read two ways. He hopes the group of SDK maintainers can simply rewrite it.

The MCP SDK Working Group cannot do that, since it does not author or own sections of the specification. Protocol changes are proposed through the SEP process, and they are owned by the relevant working group or by Core Maintainers. The SDK Working Group sits downstream: it implements accepted SEPs and coordinates reference-implementation timing with the group that originated them. What it does offer him is a forum where per-language SDK maintainers share implementation experience and surface specification ambiguities back to Core Maintainers. He can raise the unclear sentence there, and any actual protocol change would go through a SEP.